**Q: I'm new to Anthropic's claude-for-legal repo. I assumed the work-product header in product-legal's is-this-a-problem skill is one fixed string. Is that right?**

No, the header differs by user role. It comes from the `## Outputs` section of `~/.claude/plugins/config/claude-for-legal/product-legal/CLAUDE.md`, and the role is set in the `## Who's using this` section. The skill itself shows only a placeholder:

```
[WORK-PRODUCT HEADER — per plugin config ## Outputs]
```

The skill tells Claude to prepend the header when a triage reply is being pasted into a ticket, document, or channel that is broadly shared with non-legal people. A separate destination check also applies: the skill says not to silently apply a privileged header and then help paste the reply somewhere the header won't protect it.